Teaching assistants at a coding bootcamp spend their evenings on broken student projects: run the tests, open the failing file, change a line, run again. An instructor wants a Claude API helper to follow that loop in each project folder.

Two tools divide the work. The bash tool (`bash`) runs shell commands in a persistent session that maintains state, which suits a series of commands that build on one another. The text editor tool (`text_editor`) views and modifies text files to debug, fix, and improve code.

Both are Anthropic-schema client tools. Anthropic publishes their schemas and trains Claude on them, so the instructor writes no schema. Execution stays with the bootcamp's application, though. When a response has `stop_reason: "tool_use"`, the application runs the command or edit from each `tool_use` block and sends the outcome back in a `tool_result`.